A QA engineer needs her load test of the Claude apps gateway to look like 5,000 different developers, but she has one test account. Creating thousands of identities in the identity provider would take days.

While `load_test_mode` is on (Claude Code v2.1.282 or later on the gateway server), a request can carry an `x-load-test-user` header that holds a whole number of up to seven digits:

```
x-load-test-user: 4217
```

The gateway counts each distinct number as a separate developer. Every simulated developer takes the email and groups of the developer whose token came with the request, so her single token can stand in for the whole crowd while her script varies the number. All 5,000 will share that account's groups. She should do this on a dedicated test deployment with its own empty database, because the mode answers every request with canned text and never calls a model.